A successful create response is no proof that a token works. A developer may register a wrong API key in Claude Managed Agents (beta), see it accepted, and learn of the problem only when a session uses it and emits an authentication or downstream error. The session keeps running after that error. The behavior follows from how vault credentials are handled: they are stored in the form provided and go unvalidated until session runtime.